No starting model is exempt from the checks that can make Claude Opus 5.6 return a 400 error. A developer reviewing Messages API code has nine things to confirm. Is the data retention requirement met? Is `thinking` omitted or adaptive? Are earlier turns left unchanged when thinking blocks go back? Is `tool_choice` set to `auto` or `none`? Are the sampling parameters gone, and is prefill gone too? Does computer use declare `computer_toolset_20260801`? Is the advisor (beta) a supported one, and does `fallbacks` (beta) hold only permitted models? Together these make up the request requirements of `claude-opus-5-6`.